**New to compliance admin. Comment message is blocking an attestation. Refresh, escalate, or clear it?**

Rule out clearing as your opening move, because on the Security posture page in claude.ai it deletes the attestation's comment irreversibly. Between the other two, the message decides.

If it says the attestation has a comment that the page no longer shows for your organization, escalate: contact your Anthropic account team. Don't retry the save, and don't ask another member to retry it.

If it says the attestation may have a comment that couldn't be loaded, refresh: reload the page and try again. Should that message remain after the reload, contact the account team then, with the attestation still uncleared.